Editing multiple photos, creating assets, editing and organizing PDFs, and resizing video are jobs that a Claude user can start by describing the thing to be made or changed. The starting material can be an idea, an image, a video, or a document, and the marketplace listing says that Adobe can help turn it into a polished output. The plugin that offers this way of working is Adobe for Claude.